**Q: If I write enough good rules and skills for Claude Code, that makes it more capable and gets it to work harder, right?**

A: No, Anthropic treats those as separate controls. In its June 2026 article on steering Claude Code, Anthropic says the seven instruction methods (CLAUDE.md files, rules, skills, subagents, hooks, output styles and system-prompt appends) influence Claude's behavior, and that each one trades context cost against authority.

Capability and effort are set by two other dials. Which model you choose and which effort level you choose control how capable Claude is and how hard it works. Use the instruction methods to steer what Claude does, and use the model and effort level for the other two questions.